The first prototype of a recruiting agency's prompt checker replies with the plain word "OK" whenever it finishes, however long that takes. The developer wants to connect it to the agency's Claude Enterprise organization and needs the right reply format and deadline.

With Inference hooks, the checker acts as the AI security server, the HTTPS service that evaluates each governed request. Its reply is a verdict, a small JSON object. This one lets inference proceed:

```json
{"action": "allow"}
```

A deny verdict rejects the request and carries the reason shown to the user in its `deny_reason` field. The verdict has to arrive within the verdict timeout that the organization configures, which is 5 seconds by default. If the server misses it, the organization's failure handling setting either blocks the request or lets it through without inspection.